**Design note: credentials for a multi-tenant coding agent on Claude Managed Agents**

The product runs an agent that works on each customer's GitHub repository, reads Notion through its MCP server and calls one further API.

**Vault layout.** A vault holds credentials that Anthropic manages. Managed Agents permits either one shared vault or one per tenant or user; this design uses one per tenant. Inside a vault, the MCP server URL identifies an MCP credential and `secret_name` identifies an environment-variable credential.

**Notion.** Each tenant's vault holds an `mcp_oauth` credential. Our OAuth client is confidential and sends its secret by HTTP Basic auth:

```json
{
  "display_name": "Notion (workspace-foo)",
  "auth": {
    "type": "mcp_oauth",
    "mcp_server_url": "https://mcp.notion.com/mcp",
    "access_token": "<current access token>",
    "expires_at": "2026-04-02T14:00:00Z",
    "refresh": {
      "refresh_token": "<refresh token>",
      "client_id": "<your OAuth client_id>",
      "token_endpoint": "https://api.notion.com/v1/oauth/token",
      "token_endpoint_auth": { "type": "client_secret_basic", "client_secret": "..." }
    }
  }
}
```

A client that puts its secret in the request body would choose `client_secret_post` with a `client_secret`, and a public client without a secret would choose `none`. The `refresh` block turns on auto-refresh, with Anthropic posting the `refresh_token` grant to `token_endpoint`. A tenant that has only a non-refreshable access token gets no `refresh` block and loses access at expiry.

**GitHub.** The attached `github_repository` resource carries an `authorization_token`. A git proxy injects it into `git pull`, `git push` and GitHub REST calls after they leave the sandbox.

**The remaining API.** Vault credentials do not fit it, so it becomes a custom tool. Our orchestrator keeps the key, executes each allowed `agent.custom_tool_use` call and answers with `user.custom_tool_result` over the authenticated event stream it already uses. This needs no public endpoint and keeps the key away from the sandbox.